**Seeing the viewport and enlarging part of it in browser use**

Small print and tiny controls can be hard to read in a picture of the whole viewport. The Claude API's browser use toolset (`browser_toolset_20260801`) therefore offers two kinds of capture, and your application answers both with an `image` block. A rectangle given as `[x0, y0, x1, y1]` in viewport pixels, cropped and upscaled, is what `zoom` returns for its `region` parameter. The full viewport picture comes from `screenshot`, which has no required input. Either member can name a tab through the optional `tab_id` and otherwise uses the active tab.